An instructor who is new to the AI Fluency Framework and wants to understand it in depth before teaching it has two courses to take in order. AI Fluency: Framework & Foundations comes first. The reason is that the educator-focused curriculum on Claude Academy gives the foundational concepts only a light treatment. That second course, to be started afterward, is Teaching AI Fluency.